A Zoom Meeting SDK signature payload has six fields, according to the Meeting SDK reference in the Zoom plugin for Claude, a partner-built plugin in Anthropic's knowledge-work-plugins repository:

```
sdkKey, mn, role, iat, exp, tokenExp
```

The field `mn` holds the meeting number. Using the right payload fields is one of the reference's checks for signature problems, listed directly after its rule that signatures are generated server-side only.